`/imessage:access allow <handle>` lets another person reach the assistant through the iMessage channel plugin for Claude Code. The handle identifies the sender and takes one of two forms: a phone number such as `+15551234567`, or an email address such as `someone@icloud.com`. Both of those are sample values to be replaced with the real contact's details.

```
/imessage:access allow +15551234567
```